**Which file takes the SMTP settings? I'm just trying out self-hosted Claude Managed Agents and still sign in through the fake provider that the quickstart ships.**

With the quickstart's mock sign-in provider, the settings file to edit is `compose.config.oidc.yaml`. Add your SMTP server there:

```yaml
mail:
  host: smtp.example.com
  from: cma-server@example.com
  recipients:
    - alerts@example.com
  username: mailer
console:
  url: https://cma.example.com
```

Check first whether the file has a `console` section. If it does, add `url` to that one, since two `console` sections stop the server from starting. The password stays out of this file: on Docker Compose, it goes in `.env` as `CMA_MAIL__PASSWORD`, in single quotes. Restart the server when both are in place.